Priya maintains part of the Anthropic SDK for Python and wants reviewers to start catching a mistake she keeps seeing in hand-written code. She needs to know where such a rule can be written down.

The place is `REVIEW.md` in the GitHub repository anthropics/anthropic-sdk-python. The file gives code review instructions in two kinds of list: issues to report as "Important", alongside functional bugs, and issues not to report.

Only one part of the file is meant for her edit. The section headed "This repository's own rules" holds the rules for reviewing the repository's hand-written code, and it has its own report and don't-report lists. The generator writes the rest of the file, so a change anywhere else in `REVIEW.md` belongs in the generator. Priya adds her rule under "This repository's own rules".